Between July 15, 2024 and August 19, 2024, an output of up to 8,192 tokens from Claude Sonnet 3.5 was a beta capability that a Claude API request had to opt into with a header. August 19 ended the beta and removed that requirement. The header that had unlocked the longer outputs during this period, named after the model and the date it was introduced, was:

```
anthropic-beta: max-tokens-3-5-sonnet-2024-07-15
```